Checking for HTTP status 529 covers overload on non-streaming Claude Messages API requests, where that status is the normal signal. A request sent with `"stream": true` needs a second check, since a busy period might be announced within the server-sent events. A direct HTTP client finds it as an `error` event whose nested error type is `overloaded_error`:

```sse
event: error
data: {"type": "error", "error": {"type": "overloaded_error", "message": "Overloaded"}}
```

With an Anthropic SDK, application code doesn't see these two lines; the stream ends and its reader is handed an error.